A sales engineer has two requests open. One customer lists 100, 500 and 1,000 pieces. The other writes "500 to 2,000 depending on the program." He wonders whether to record them the same way.

Under the `customer-inquiry-intake` skill in Anthropic's Claude for Manufacturing plugin, they are recorded differently. The first request is a set of quantity breaks, and each break is captured as its own entry with its unit of measure, giving three entries. The second is a range. For a range, the skill has Claude capture the endpoints, here 500 and 2,000, and note that it is a range rather than a set of breaks. The note is needed because the two forms ask for different quotes. In neither case is anything averaged into a single quantity.